Cache eligibility does not extend to a Claude API `role: "system"` message with `clear_at: "next_user_message"`, the one-turn message from the beta `mid-conversation-system-clear-at-2026-08-21`. Putting `cache_control` on it returns a 400 error. The breakpoint, which marks where the cached prefix ends, belongs on the user turn just before it:

```json
{"role": "user", "content": [
  {"type": "text", "text": "Continue the migration.", "cache_control": {"type": "ephemeral"}}
]},
{"role": "system", "content": "Report blockers first.", "clear_at": "next_user_message"}
```